When structured output from Claude Haiku 5.5 ends partway through the JSON, some of the Claude API's troubleshooting advice is aimed at other models. A developer on Claude 5.5 or earlier, or on Claude Mythos Preview, can set aside the points about stopping before the limit, about output that isn't returned in the response, and about allowing space for two times the output. Those points were written for models later than Claude 5.5. They appear in the structured outputs entry named "The JSON is cut off".